**What the history holds if a hold fails midway**

Consider an exception raised while an async tool loop is pausing on Claude's `wait` call. The history in `messages` has no trace of that call, so it contains no `tool_use` block from that response without a matching `tool_result`. The order of steps produces this outcome: the loop collects a result for every call in the Claude Messages API response first and stores the response afterward. Anthropic's Python example does the storing with its `add_response` helper, called once all answers are built.